Before spending the host's Linear key on an agent's request, orchestrator code for Claude Managed Agents confirms three things: the event is a custom tool call, it targets the expected tool, and permission came back as allowed. The orchestrator is your process that reads the session's stream.

```ts
if (
  event.type === 'agent.custom_tool_use' &&
  event.name === 'linear_graphql' &&
  event.evaluated_permission === 'allow'
) {
  const result = await linear.request(event.input.query, event.input.vars) // host's key
}
```

Events marked `ask` or `deny` skip this TypeScript branch and are handled elsewhere. The field holding that verdict is `evaluated_permission`.